**Q: I've drafted my rulebook with the Claude Code Migration Kit. Why is there another step before translation starts?**

The rulebook, which decides each translation question once, has never met real code at that point. Step 2 of the kit (GitHub repository anthropics/code-migration-kit-with-claude-code) stress-tests it before any fan-out, meaning before translation work is spread across parallel agents. You run the step with `prompts/03-stress-test.md`. It has two parts: a bakeoff, which compares a rule-following translation with one made without the rules, and a pilot, which is a trial run of the production pipeline. When these exercises suggest changing a rule, the agents do not edit the rulebook themselves. Amendments are queued for you, the human, and are never self-applied.